**Claude Tag Bundle deletion and other non-API tasks**

A Claude Tag Bundle can't be deleted through the Claude Tag API; deletion is done in claude.ai. Claude Tag spend limits are managed in claude.ai as well. Settings follow a similar split: the API has six settings, and changing any Claude Tag setting that isn't one of those six is a claude.ai task. These three items are examples of what stays in claude.ai and not a complete inventory. The API is in beta for Claude Enterprise organizations only.